Watching one agent's shell commands scroll past felt manageable to Oskar, who builds irrigation-controller software for greenhouses. He assumed he could supervise a multiagent review the same way from his everyday terminal.

Claude Platform's Python orchestration mode example makes that harder. During fan-out, the step where subtasks are handed to subagents, it runs several agents in parallel:

```python
MAX_CONCURRENT = 10
```

That constant caps how many subagents run at the same time. Each agent can execute model-written bash commands directly on the host machine, and no sandbox contains them.

Oskar's decision therefore comes before launch: he should start the script only in a directory and environment he is comfortable exposing. For anything beyond local experimentation, the example needs sandboxing added first.